**Recipe: a deployment check that the right API key is installed (Python SDK)**

A production service deployed with a development key sends its Claude API requests to the wrong workspace, the unit that scopes resources such as files and message batches. A short script can catch the mix-up before traffic starts. It sends one Messages API request and compares the `anthropic-workspace-id` response header with the ID you expect.

Set `ANTHROPIC_API_KEY` to the service's key. For this check it should be a key scoped to one workspace and not an Admin API key.

```python
import anthropic

EXPECTED_WORKSPACE = "wrkspc_01JwQvzr7rXLA5AGx3HKfFUJ"

client = anthropic.Anthropic()

response = client.messages.with_raw_response.create(
    model="claude-opus-5-6",
    max_tokens=1024,
    messages=[{"role": "user", "content": "Hello, Claude"}],
)
actual = response.headers.get("anthropic-workspace-id")

if actual != EXPECTED_WORKSPACE:
    raise SystemExit(f"Key resolved to {actual}, expected {EXPECTED_WORKSPACE}")
```

Calling `create` through `with_raw_response` yields an object with `headers`, and the header's value is the workspace that the key resolved to.

**After a mismatch.** Compare the reported ID with the `scope` field of your Developer API keys in the Admin API. That field carries the ID of the workspace a key is scoped to, so a key scoped to the default workspace shows the default workspace's ID there.

**Beyond Messages.** The header accessors are not limited to this endpoint. They read `anthropic-workspace-id` from other Claude API endpoints, including the Claude Managed Agents APIs. A service that creates agent sessions can read the header from the session-creation response and note the workspace that each session belongs to.